**Q: I like keeping guidance next to the code it describes, so our billing skill sits in `services/billing/.claude/skills`. Is it worth moving to the top level?**

Move it if the agent should know about it from the beginning. When Claude Managed Agents (beta) starts a session with a mounted GitHub repository, it announces only the skills in the root `.claude/skills` directory. A `.claude/skills` folder located anywhere lower, such as in a package subdirectory, isn't announced at session start.

Your billing skill isn't unreachable where it is: it can still surface when the agent reads files under `services/billing`. For discovery at startup, place it at `.claude/skills/<skill-name>/SKILL.md` at the repository root.